**Parsing a session response: strings, objects and one array**

A parser for Claude Managed Agents session responses meets a constant string `"session"` in `type`, a unique ID in `id`, a readable name in `title` and an environment ID in `environment_id`. Three ISO 8601 strings follow: `created_at`, `updated_at` and one that may be null, `archived_at`. Agent configuration arrives as the `agent` object and timing statistics as the `stats` object. Attached files, repos and memory stores come in an array named `resources`.